`ant beta:organization:invites` is the `ant` CLI command group for invitations to an Anthropic organization, part of the Claude Admin API. It takes three subcommands: `create`, `list` and `delete`. The matching SDK accessor, written in Python, is `client.beta.organization.invites`, whose methods carry the same three names, and raw HTTP calls go to `/v1/organizations/invites`. On the invite list, `--limit` caps the results, unlike most `ant` list commands, where it sets the page size.

```bash
ant beta:organization:invites list --limit 10
```